**What fields does each finding have in the JSON report?**

*Mapping the Claude Cookbook vulnerability detection agent's output to our tickets. Exact shape?*

The Python Claude Agent SDK tutorial (April 22, 2026) defines an object with a required `findings` array:

```python
REPORT_SCHEMA = {
    "type": "object",
    "properties": {
        "findings": {
            "type": "array",
            "items": {
                "type": "object",
                "properties": {
                    "id": {"type": ["string", "null"]},
                    "category": {"type": ["string", "null"]},
                    "severity": {"type": "string", "enum": ["critical", "high", "medium", "low"]},
                    "file": {"type": ["string", "null"]},
                    "description": {"type": ["string", "null"]},
                    "recommendation": {"type": ["string", "null"]},
                },
                "required": ["id", "category", "severity", "file", "description", "recommendation"],
            },
        }
    },
    "required": ["findings"],
}
```

All six keys are required on every item. `severity` must be one of four lowercase values, `critical`, `high`, `medium` or `low`, and cannot be null. The other five fields accept a string or null, where null means not applicable.